**Three review skills compared in MCP Connections - Automations.app**

Automations.app's Claude marketplace plugin, MCP Connections - Automations.app, includes three skills that can review part of an MCP (Model Context Protocol) setup. They differ in what they examine and in whether they also help make a design choice. The descriptions below follow the plugin's listing.

| Skill | Action | Subject | What it covers or uses |
|---|---|---|---|
| `mcp-auth-method-selection` | Choose or review | A documented external MCP authentication mechanism | OAuth, custom header API keys, bearer tokens, truly public tools |
| `mcp-oauth-connection-review` | Plan or review | An MCP OAuth authorization flow | Resource and authorization-server metadata, issuer/resource binding, PKCE, explicit account selection |
| `mcp-read-only-tool-review` | Review | MCP tools | Actual read-only behavior, downstream effects, sensitive results, account isolation |

The first two skills overlap on OAuth but work at different levels. For `mcp-auth-method-selection`, OAuth is one of four named options, and the skill does its choosing or reviewing without exposing secrets. For `mcp-oauth-connection-review`, OAuth is the whole subject, and the skill works through the authorization flow itself.

The third skill leaves authentication aside and looks at the tools. Its listed action is review alone, and its timing is stated: `mcp-read-only-tool-review` is applied before narrowly scoped access is approved. What it checks is whether a tool actually behaves as read-only, together with its downstream effects, any sensitive results and the isolation of accounts.